When you write error handling for a client that calls `/v1/compliance/*` endpoints, prepare for six specific 4xx statuses and for the 5xx range. The six are 400, 401, 403, 404, 409, and 429. Together with 5xx responses, they make up the common error responses of Anthropic's Compliance API, the interface that Claude Enterprise and Claude Console customers use for programmatic access to their organization's Activity Feed.